Neema Perera routes her team's Claude Code traffic through an in-house gateway by setting `ANTHROPIC_BASE_URL`. She is about to upgrade and wonders whether a gateway that doesn't understand newer request features will start breaking sessions.

One change in Claude Code 2.1.304 concerns her directly: tool search is now on by default behind a custom `ANTHROPIC_BASE_URL`. The release also built in a fallback. If the gateway answers a request with a 400 or a 422, Claude Code retries that request without tool search. For Neema, this means her team gets tool search without turning it on, and a gateway that rejects those requests with either status code receives a second attempt that leaves tool search out.